# Choosing a replacement for a legacy workspace API key on Claude Platform

A workspace key is the legacy type of Developer API key on Claude Platform. It acts as no one and works in the workspace where it was created. Because no identity owns it, the key stays usable after the people who set it up have left. Replacing it provides better security and observability.

The right replacement depends on where the code runs.

| Where the code runs | Replacement |
|---|---|
| A workload with an identity provider | Workload Identity Federation |
| Your own computer, run by you | CLI sign-in |
| Anywhere else | A personal key or a service account key |

**Does the workload have an identity provider?** If so, move it to Workload Identity Federation. That method needs no long-lived key.

**Do you run the code on your own computer?** Use CLI sign-in in place of the workspace key.

**Is neither true?** The code still needs a key, so give it one that is tied to an identity. A personal key acts as you, with your roles, and stops working when you leave the organization or are removed from it. A service account key acts as a service account and stops working when that account is archived. A tool that only you run fits a personal key. A shared or unattended workload fits a service account key, which survives the departure of any one person.

These choices concern keys created in the Claude Console. Claude Platform on AWS has keys of its own, and you create those in the AWS Console.